A machine learning engineer who recently joined a drug discovery team is asked to review an integration pipeline. He wants to know where the model learns which technology or study a cell came from, and which part of it is supposed to hold only biology.

The architecture of sysVI (System Variational Inference) shown in the scvi-tools skill of Anthropic's bio-research plugin answers both questions. Input counts go into an encoder, which also receives system information and is conditioned on it. The encoder produces a latent representation called z, which is labeled biological. A decoder then takes z, receives system information as well, and outputs reconstructed counts. System information, meaning technology, study or lab, therefore enters at two points, the encoder and the decoder. The latent z between them represents biological variation: cell type, state and trajectory.